**We'll set up MCP tunnels by hand on hosts running different Linux distros. How do I create a CA that doesn't depend on each machine's OpenSSL defaults?**

Spell out the extensions on the command line. The manual Docker Compose install for MCP tunnels on Claude Platform (research preview) builds a self-signed CA this way, run from `mcp-tunnel/`:

```bash
openssl req -x509 -newkey rsa:2048 -nodes \
  -keyout data/ca.key -out data/ca.crt \
  -days 3650 -subj "/CN=mcp-tunnel-ca" \
  -addext "basicConstraints=critical,CA:TRUE" \
  -addext "keyUsage=critical,keyCertSign,cRLSign" \
  -addext "subjectKeyIdentifier=hash"
```

You get a 2048-bit RSA key and a certificate valid for 3650 days. Because the three `-addext` options are explicit, the CA satisfies the tunnel's certificate requirements whatever the distro's `openssl.cnf` contains. The manual flow needs `openssl` 1.1.1 or later.